Email Marketing Skills - Automations.app is a plugin in the Claude marketplace, published by Poptin. It bundles 21 skills aimed at the planning side of email marketing: laying out campaigns, designing email automations, defining subscriber segments and shaping signup flows. A marketer who installs it gets these 21 skills as one package rather than as separate listings.